**String or array? The type of `content` in the Claude Messages API**

*I sent `content` as a string, so I figured I'd get a string back. My string handling broke. Why?*

Requests and responses follow different rules. In a Messages API request, a message's `content` can be either a string or an array of blocks. A response's `content` is an array of blocks, whichever form you sent. A request message can be this simple:

```json
{"role": "user", "content": "Hello, Claude"}
```

The `content` of the reply comes as blocks:

```json
[{"type": "text", "text": "Hello!"}]
```

Read the text from the blocks whose `type` is `text`. Since requests accept arrays too, you can put a response's `content` back into `messages` as an `assistant` message without converting it.